Workload Identity Federation, which authenticates workloads to the Claude API with short-lived tokens, can replace a static API key without downtime in four steps:

1. Set up federation in parallel and confirm the federation rule (the match conditions for incoming JWTs) matches the workload's token. Keep `ANTHROPIC_API_KEY` for now.
2. Run `ant auth status`; the API key still wins.
3. Unset `ANTHROPIC_API_KEY` wherever it is injected, then rerun `ant auth status` to confirm federation wins.
4. Once the workload runs on the federated token, delete the key on the Claude Console API keys page, `platform.claude.com/keys/api-keys`.